The handler in a dental-supply ordering assistant throws an exception: it got a "bucket works again" message with no matching "bucket broke" message on file. The developer had assumed the two always come in pairs.

They don't. `external_storage.failed` and `external_storage.recovered` are organization webhook events (beta, Claude API) about customer-owned storage buckets, and either one can be missed. As a result, an endpoint might receive `external_storage.failed` twice in a row, or `external_storage.recovered` with no `external_storage.failed` before it. The handler should accept both sequences.

These events also shouldn't be the only signal about the bucket. Two more belong alongside them: watching for objects arriving in the bucket while the app sends requests, and catching up on missed events at a regular interval, such as once a day. Anthropic doesn't announce when it drops an event.